**Q: What does a finished /vendor-ai-review report contain?**

The report from the `/vendor-ai-review` skill in Anthropic's ai-governance-legal plugin (claude-for-legal repository) is titled "Vendor AI Review: [Vendor Name]". It first records the document reviewed, the review date, the use case(s) and the governance tier: Standard, Elevated or High. Six sections follow:

1. Bottom line: two sentences on whether deployment can proceed under the terms and what has to change first, plus issue counts by severity (🔴 critical, 🟠 significant, 🟡 note, 🟢 aligned)
2. Term-by-term
3. AI addendum status
4. AI policy consistency
5. Recommended redlines
6. If they won't move